Beth runs the front office of a veterinary clinic and has heard colleagues talk about teaching Claude Cowork their way of working. She likes the idea but can't decide what she would teach it first.

The feature in question is a skill, a reusable folder of files that shows Claude how to do one kind of work the way the user wants. A good first candidate is any process she repeats: a report she runs, a format she always uses, or a checklist she follows. Another clue is a recurring process she is tired of re-explaining.

For Beth, the Friday inventory report qualifies, and so does her checklist for new-client paperwork. She can jot one down today without building anything, then come back and build the skill with Claude when she has time.